A fund administrator typed the wrong per-unit price when marking a token to market last quarter, and now wants the existing record corrected. In TRES Finance that record is a reevaluation, an adjustment to the fair market value of inventory lots at a point in time. The tres-cost-basis skill in the TRES Finance plugin for Claude Code provides the `updateReevaluation` mutation for changing one. All five arguments are required, so the call carries `timestamp` (a DateTime), `assetClassId` and `currency` along with `reevaluationId` and the new `unitPrice` (a Decimal), even when only the price is changing. The mutation returns a `status`.

```graphql
mutation UpdateReevaluation(
  $reevaluationId: Int!,
  $unitPrice: Decimal!,
  $timestamp: DateTime!,
  $assetClassId: Int!,
  $currency: Currency!
) {
  updateReevaluation(
    reevaluationId: $reevaluationId,
    unitPrice: $unitPrice,
    timestamp: $timestamp,
    assetClassId: $assetClassId,
    currency: $currency
  ) {
    status
  }
}
```